**Q: What's a safe `temperature` for Claude Fable 5.2? I'd rather pick a number that won't error out and move on.**

Don't pick one. Anthropic's guidance for Claude Fable 5.2 (`claude-fable-5-2`) is to send no `temperature` at all, and the same goes for the other two sampling parameters, `top_p` and `top_k`. Some values of these parameters make Claude Fable 5.2 respond with a 400 error, so a request that omits all three is the recommended form. If you're debugging an existing failure and need to know whether a particular value caused it, look at the Sampling parameters page of the Claude Platform docs, which lists the values that return a 400 error.